**Q: Isn't `comps` in the Daloopa plugin for Claude just a short name for `comp-sheet`?**

No. They appear as two separate skills in the Daloopa plugin's listing in the Claude marketplace, each with its own description. The `comps` skill performs "Trading comparables analysis with peer multiples and implied valuation." Trading comparables analysis values a company by reference to similar publicly traded companies. Peer multiples are those companies' valuation ratios, and the implied valuation is the value that those ratios suggest for the company being studied.

By contrast, `comp-sheet` is listed as building an industry comp sheet Excel model with deep operational KPIs (key performance indicators). For peer multiples and implied valuation, the Daloopa skill to pick is `comps`.